An independent electrician knows his profit after expenses and wants to work out what he owes for Social Security and Medicare on it. The tax-season-organizer skill in Anthropic's Small Business plugin calls this self-employment (SE) tax and gives Claude a formula using 2025 tax-year figures:

```
SE tax base     = net profit × 92.35%
SE tax          = SE tax base × 15.3%
Deductible half = SE tax ÷ 2
```

The rate is not applied to the whole profit. Multiplying by 92.35% removes 7.65%, which accounts for the employer-equivalent deduction. The 15.3% rate combines 12.4% for Social Security and 2.9% for Medicare. The Social Security portion applies only up to the wage base, which is USD 176,100 for 2025. Half of the SE tax is deductible and reduces taxable income. For any year other than 2025, the skill requires the numbers to be checked against that year before use.